**Q: Long MCP tool keeps timing out in Claude Code. Fix?**

Make the tool send progress updates until its work is done. The formal name for these is progress notifications. Each one is a short message that says how far along the tool is, and each one restarts Claude Code's wait for the tool.

Take a tool named `install_on_tablets` that installs new software on 12 tablets, one at a time, at about a minute each. On a server that Claude Code reaches at a URL, Claude Code waits five minutes by default, so it would end a silent 12-minute job early. If the tool sends a message after each tablet, Claude Code keeps waiting until all 12 are finished.

This fix is for Claude Code. The Claude app limits a tool call's total time instead.